**Hard prompts sometimes return with the answer cut off or missing entirely. What's eating my tokens?**

A likely cause is thinking. On the Claude Messages API, the reasoning Claude does before answering counts toward `max_tokens`, and a long stretch of it can consume the whole limit before the answer even begins.

There are two fixes: raise the limit so both parts fit, or lower effort, which controls how readily and deeply Claude thinks. The limit is spelled differently in some SDKs:

| SDK language | Name |
|---|---|
| Python | `max_tokens` |
| PHP | `maxTokens` |
| Java | `.maxTokens()` |
| C# | `MaxTokens` |
| Go | `MaxTokens` |